**Since Claude Managed Agents runs on Anthropic's side, my custom tool code gets executed there automatically, the way the Agent SDK called it for me. Right?**

Both parts of that are mistaken. In Claude Managed Agents (beta, header `managed-agents-2026-04-01`), a custom tool, meaning one declared on the agent with `"type": "custom"`, keeps running in your own process. Automatic dispatch is also gone: the Claude Agent SDK invoked your `@tool` functions itself, but here your client does that job.

The sequence has three steps. Watch the session's event stream for an `agent.custom_tool_use` event, call your function, and then explicitly send the output back as a `user.custom_tool_result` event. The tools that do run automatically in the session sandbox are the built-in ones, which you enable with `{"type": "agent_toolset_20260401"}`.